**Q: The Safety Cases on our old EFS bucket have all closed. What's left to bring its replacement online?**

For Enterprise Frontier Safeguards (EFS, in beta) on Claude Models on Google Cloud (Google managed), three steps remain now that the Safety Cases, the possible-misuse reports in the old bucket, are closed:

1. In `main.tf`, add a second module block and a second output, both under new names, then run the Terraform commands again.
2. Set up notifications for the new bucket.
3. Sign in as an admin and save the new bucket.

The old bucket's job continues after that. Keep it working until it expires, since Anthropic still needs it for the data that was already stored.